# Incident review: a Java chat service that kept uploading the whole conversation

**Setup.** A tutoring service used the Claude Java SDK (3.2.0) and its helper for message threads, the Messages API beta that stores a conversation on the server for a short time.

```java
var thread = client.beta().messages().thread(ThreadCreateParams.builder()...build());
thread.send("...");
```

**Symptom.** For a few conversations, request sizes kept growing. Every turn eventually succeeded, yet each one uploaded the full history.

**Cause.** When the API can't continue a thread, it returns a 404 with `thread_not_found`. The helper then replays: it sends the full conversation from memory in a new create request. After an ordinary expiry, one replay is enough and later turns are small again. These conversations were ones the API couldn't store, so the continue request straight after each replay returned `thread_not_found` once more. The helper had been created with default settings, and in that mode it replays such a conversation in full on every turn.

**Fix.** The team created the helper with `continue_unthreaded`, using the Java spelling of the option (it differs per language; Python writes `unsupported_request_behavior="continue_unthreaded"`). With that setting, a repeated `thread_not_found` right after a replay makes the helper send that turn and every later one without `thread`. Those conversations still send the full history, as any unthreaded request does, but they no longer begin each turn with a failed continue request.

**Side effect noted.** The same setting changes how `thread_unsupported_request` is handled. By default that error reaches application code, as does `thread_fingerprint_mismatch`. With `continue_unthreaded`, the helper answers `thread_unsupported_request` itself by dropping `thread` from that turn onward.